**Ending Claude Tag's private suggestions for a whole channel**

A team that wants nobody in a Slack channel to receive Claude Tag's private suggestions, the one-person cards offering help, needs a channel-level change, because **Mute for a week** affects only the person who selects it. The change is made under **How Claude participates**, the setting that governs when Claude replies in the channel. Pick **Only when @-mentioned**, and Claude stops sending suggestions there.